**Q: A coworker from another of our company's Claude Enterprise organizations invited me to an artifact, and I get "This invitation isn't available." What did I do wrong?**

Check how you're signed in. For these invitations between organizations (beta on Enterprise), you need to be signed in with an email address at a domain your company has verified, and to an organization under the same parent organization. If you belong to several organizations or also have a personal account, switch to the right one first. Otherwise you see "This invitation isn't available" or "Page not found." To comment, edit, or open a doc or sheet, you also need Artifacts turned on in your own organization.